**Q: I wrote my own `soft_deny` and `hard_deny` lists for auto mode in my Claude Code user settings, so the built-in rules are gone now, right?**

That no longer holds as of Claude Code 2.1.359. That release, dated January 5, 2027, changed the auto mode `soft_deny` and `hard_deny` lists in user settings so that they add to the built-in rules rather than replace them. Your entries are in force, and the built-in ones apply alongside them.

If you want your lists to replace the built-in rules, user settings are the wrong place for them. Supply the lists through the `--settings` flag or through managed settings, which are the two routes that replace the built-in rules.